**`ANTHROPIC_API_KEY` in the Python MCP chatbot client**

`ANTHROPIC_API_KEY` is the environment variable that holds the Anthropic API key for the Python client in the Model Context Protocol (MCP) tutorial "Build an MCP client". The key comes from the Claude Console and is saved in a `.env` file, which is then listed in `.gitignore`:

```bash
echo "ANTHROPIC_API_KEY=your-api-key-goes-here" > .env
echo ".env" >> .gitignore
```

In `client.py`, the `python-dotenv` package loads the file:

```python
from dotenv import load_dotenv

load_dotenv()  # load environment variables from .env
```

Keep the key secure.